Enable a small group, watch the telemetry, and then expand access: Anthropic follows this sequence as its default posture and calls it admin-paced rollout. Deputy CISO Jason Clinton presents it alongside a rule for acting on what Anthropic's four agent risk questions reveal, namely that an agent should receive only the narrowest capability sufficient to finish its task. That rule, also treated in Anthropic's Zero Trust for AI Agents white paper, is the principle of least agency.